Checking that a library behaves the same across three Ruby releases is possible inside one Anthropic-managed sandbox, because versions 3.3, 3.2 and 3.1 are all pre-installed in `cloud` environments of Claude Managed Agents (beta). By default, `ruby` means 3.3. Packages are handled with RubyGems and Bundler. Changing versions affects the current shell and is done by sourcing the matching script found on `PATH`, one of the `use-ruby-*` scripts.